# Runbook: version checks for Claude apps gateway team routing and sign-in notices

Two `gateway.yaml` features depend on the Claude Code version.

| Feature | Purpose | Minimum version |
| - | - | - |
| `groups` on an upstream, any provider | Limits the upstream to developers in the listed identity provider groups | v2.1.314 on every gateway replica |
| Top-level `login_notice` | Shows up to 500 characters of text at sign-in | v2.1.319 on every gateway replica, plus the developer's machine for the terminal screen |

## Rolling forward

1. Bring every replica to the required version before relying on either key.
2. For `login_notice`, check both places where it appears under the heading `Notice from <gateway hostname>`: the gateway's verification page in the browser and the interactive sign-in screen in the terminal. The terminal screen also needs v2.1.319 or later on the developer's machine.
3. Review the notice's wording. It is displayed before sign-in, which means that anyone able to reach the gateway can read it.

## Rolling back below v2.1.314

Edit the file before the rollback:

1. Delete each upstream that has a `groups` list, meaning the whole entry. Deleting just the `groups` line leaves the upstream in place and open to every developer.
2. Delete every `upstream_model` key (the per-upstream model IDs in the `models` section) that names one of those upstreams.
3. Delete every pricing override that names one.
4. Verify that at least one upstream remains.

If step 2 or step 3 misses a reference, the gateway refuses to start and reports `references unknown upstream`.